The `slack-messaging` skill, from the partner-built Slack plugin in anthropics/knowledge-work-plugins, states when it should be used. It applies any time a Slack message is being composed or drafted, or a user is being helped to write one. Three tools are named explicitly as cases it covers: `slack_send_message`, `slack_send_message_draft` and `slack_create_canvas`.